**Q: So here's a weird one. The Compliance API listed a remote session, I asked for its messages right away, and got a 404. How can it be listed but not exist?**

Check the session's `status` in the list response, because `pending` produces exactly this. `pending` is a brief, transient state that resolves before the session has any transcript content. The two endpoints treat it differently: List remote sessions (`GET /v1/compliance/apps/sessions/remote`) includes `pending` sessions, whereas the messages endpoint, which serves transcripts, returns 404 for them.

Since no transcript content exists during that state, you have missed nothing. Skip `pending` entries when fetching transcripts and request their messages later, after the status has changed.